**Creating customer profiles as a reseller of Claude API access**

Resellers have one extra step when they set up a customer for Linked billing, which is in beta on Claude Platform. A user profile created with no type specified comes out as an `application` profile, so the default isn't the type that a reseller sends. If your organization resells API access, name the type at the time that you create the customer's profile by sending `"access_type": "passthrough"`.